A pharmacy-shelf restocking robot acts whenever its controller sees a request from a helper agent. Once, an error for a request showed up first, the request followed, and the robot moved anyway.

The controller reads the primary thread's stream in a Claude Managed Agents session with async tools (beta, header `managed-agents-2026-04-01`). A subagent's call that waits on the developer reaches that stream immediately. A result the server writes for the call appears on the subagent's stream. If the server closes the call or the developer denies it, a copy of the error result also appears on the primary stream, and the copy can arrive before the call's own event.

The controller should record results as they arrive and never start a call that already has one. It can't count on the copy either: if the subagent's thread is archived, its call might get none.